Bao's long-lived runner pods are labeled by hand, while a script launches others on demand. He wants one firewall rule set for the proxy that all of them use inside a single cluster.

The example NetworkPolicy for the Claude Code self-hosted Agent Proxy, `agent-proxy-network`, fits runners in the same cluster and covers every pod in the `agent-proxy` namespace. It allows:

- Ingress on 8443 from pods in `claude-runners` labeled `app: claude-runner`
- Ingress on 8081 from a monitoring namespace
- Egress to `kube-dns` on port 53 over UDP and TCP
- Egress to `0.0.0.0/0` and `::/0`, except blocked ranges

The runner rule reads:

```yaml
ingress:
  - from:
      - namespaceSelector:
          matchLabels:
            kubernetes.io/metadata.name: claude-runners
        podSelector:
          matchLabels:
            app: claude-runner
    ports:
      - port: 8443
```

Bao's launch script is a `spawn-runner` hook, which starts runners for the orchestrator. He adds the `app: claude-runner` label to the pods it starts too.